**Q: If I schedule a Claude Code job for the middle of the night, do I have to leave my laptop open and plugged in?**

Not if you use a cloud scheduled task (formerly called a routine). These tasks execute on Anthropic-managed cloud infrastructure, so they keep working when your laptop is closed. They can also run on your organization's self-hosted environment when they are routed there, and your laptop isn't needed in that case either.

Check which feature you picked, though. Desktop scheduled tasks and the `/loop` command schedule work on your own machine instead of in the cloud. Cloud scheduled tasks in Claude Code are in research preview, and their behavior and limits may change.